**Testing an MCP server before it is attached to an application**

A developer building a Model Context Protocol (MCP) server in Python needs some way to check that it works without wiring it into a complete application. The Python MCP SDK covers this need with a built-in tool that runs in the browser and supports real-time testing and debugging of the server. That tool is called the MCP Inspector.